Adding a second workspace to a Claude Platform `ant` CLI setup without giving up the everyday one takes two steps. An interactive sign-in token never spans more than a single workspace, so the new workspace needs a separate sign-in, chosen in the browser or given with `--workspace-id`. Afterward the newly signed-in profile is the active one and the usual profile has to be restored. The commands are `ant auth login --profile other-ws` for the sign-in and `ant profile activate default` for the return, using one named profile per workspace.